`~~category` is the placeholder pattern used in the files of the Legal Productivity Plugin, which Anthropic publishes in its knowledge-work-plugins GitHub repository. Each placeholder stands for whatever tool the user connects in the named category, not for one fixed product. A reference to `~~cloud storage`, for example, might mean Box, Egnyte, or any other storage provider that has an MCP server.